Signing in to a connector that a plugin brings ends with a claude:// link back to Claude Desktop. For that reason the Claude tab stops offering such a sign-in once an administrator of a third-party (3P) deployment prevents external apps and websites from opening the app through those links. The key that prevents it is `disableDeepLinkRegistration`, a boolean that defaults to false and was introduced in version 1.6889.0.